A university research lab wrapped up a two-year project, and Hannah, the department's IT coordinator, is clearing out the leftover teams in their Claude Enterprise tenant. She wants to remove the project's team entirely.

The Claude API's beta organization endpoints delete an RBAC Group with this call, using the group's ID:

```
DELETE /v1/organizations/rbac_groups/{rbac_group_id}
```

One condition can stop her. Groups provisioned by an identity provider, which have source type `"scim"`, cannot be deleted via the API while a directory is connected. If the lab's group came from the university's identity provider and that directory is still connected, the API will not delete it. A group that was created through the API carries source type `"direct"`, so this particular restriction does not apply to it.